**I build connectors for several clients. How do I tell which of them can use Claude Academy data?**

*Before I quote the work, I'd like a short list of things to confirm with each client about pulling course records through the Admin API.*

Ask three questions. First, is the client a Claude Enterprise organization? The Admin API endpoint that lists Claude Academy enrollments (each one a member's record in one course) is available only to those. Second, does the organization have HIPAA readiness enabled? If it does, the endpoint isn't available to it, even though it's on Enterprise. Third, can the client supply an Enterprise Admin API key with the `read:academy` scope? Calls to the endpoint need a key that carries that scope.